Inspecting an API response for a Claude Managed Agents (beta) session will never reveal the GitHub Personal Access Token that was supplied for a mounted repo; the platform does not echo it. That token, which needs access to the repository, goes in `authorization_token`. It is one of three mandatory fields on a `github_repository` resource, alongside `url`, holding the repository's GitHub address, and `type`, set to `"github_repository"`. TypeScript form:

```ts
{
  type: 'github_repository',
  url: 'https://github.com/owner/repo',
  authorization_token: process.env.GITHUB_TOKEN,
}
```